**Respond in all channels** is a switch for Claude Tag, the Claude app that works in Slack channels. It sits at the top of the **General** tab of **Claude's access > Channels > Slack**, and turning it off makes Claude off by default. A workspace's or channel's own **Enable Claude Tag** setting takes precedence over the **Slack** page. One switched on during an earlier pilot keeps Claude active until you open its page on the **Channels** tab and click the **Use inherited setting** link under its switch.